A server session or database is where a production app should keep a Zoom Team Chat API token, and localStorage is suggested for the demo case. Either way, the callback page does the storing and then sends the browser back to the app. This distinction closes the in-app web flow pattern described in the Team Chat OAuth setup example of the partner-built Zoom plugin for Claude, found in the anthropics/knowledge-work-plugins GitHub repository.